A marketing agency has outgrown its Claude Team plan and is moving to self-serve Enterprise. Its bookkeeper, Lena, wants the new bills to come out of the agency's bank account, but she can't find a way to pay for the upgrade like that.

The order of steps explains it. An organization upgrading from a Team plan to self-serve Claude Enterprise pays by credit card during the upgrade itself. ACH bank transfer becomes an option once the upgrade is complete. Lena should finish the upgrade with the agency's credit card, then open **Organization settings > Billing** and switch the payment method to ACH. Brand-new self-serve Enterprise organizations have a different path: they can choose ACH, credit card, or debit card right at signup.